**Q: Is "effective" a filter I pass to `spendLimits.list()`? I want the effective spend limits for my organization.**

Effective spend limits have their own sub-resource and endpoint. In the Anthropic TypeScript SDK, the beta call is:

```ts
const effective = await client.beta.organization.spendLimits.effective.list({ ...params });
```

It sends GET /v1/organizations/spend_limits/effective, and what comes back is a `BetaSpendSummariesPageCursor`. That differs from `client.beta.organization.spendLimits.list({ ...params })`, which requests GET /v1/organizations/spend_limits and returns `BetaSpendLimitsPageCursor`. Code written for one return type should not be assumed to fit the other. The `effective` sub-resource has `list` as its single method.